**Pilot-based cost estimation for Claude evals**

Pilot-based estimation prices an eval of a Claude application from a measured trial instead of from assumptions. It takes three steps:

1. Run at least one real case, once the eval's owner has approved paid calls.
2. Read `usage`, the token data reported for that run.
3. Multiply up to the size of the full eval.

The measurement matters because guessed token counts are routinely off by 3-10×. Figures surveyed from historical logs do not replace the pilot as the base for the multiplication.